A single source of truth for a brand, applied to each piece of content that AI generates, is the result that one listing in the Claude marketplace promises. To build it, the plugin looks through meeting transcripts, Slack, Gong, Confluence, Google Drive and Notion and keeps the strongest brand signals. This description comes from the listing for Brand Voice.